Some agent actions should wait for approval regardless of whether the user has told the agent to proceed. With Claude Opus 5.6, the first step toward that behavior is stating the requirement as a system prompt rule. Prompt wording alone cannot promise compliance, so a developer whose rule allows no exceptions adds a second layer by enforcing the same rule in the application itself.